Ana keeps the usage ledger for a legal-research startup. Her script copies the headline token counts from each Claude response, and she asks whether those counts already cover the work of summarizing an old context during a long session.

They do not. In the Claude beta Messages API, compaction is the server-side request that summarizes a context being closed, and it appears as a `compaction` entry in `usage.iterations`. That entry's tokens are not included in the top-level `usage` fields, so a ledger that reads only those fields leaves compaction out.

To record compaction usage, Ana reads those entries separately:

```python
compactions = [e for e in usage["iterations"] if e["type"] == "compaction"]
```

She lists them on their own line beside the top-level figures. Their counts describe the compaction operation itself, not the size of the context that was compacted away.